Someone who codes in Claude Code, works in Claude Cowork, and chats on a phone through Claude Mobile (iOS or Android) does not need separate prepaid credit for each product. Once the plan's limits are exceeded, all of that activity draws on a single pool, which also serves Claude, Claude Desktop, and third-party products that use the person's Claude account. That pool is the usage bundle balance, available to Pro, Max, Ultra, and Team plans.